**Q: We already run software composition analysis on our builds. That covers supply chain risk for our agents too, doesn't it?**

Not fully. Anthropic's "Zero Trust for AI Agents" guide contrasts agentic ecosystems with static software supply chains: agentic systems often compose their capabilities at runtime, loading external tools and agent personas dynamically. The guide says this expands the attack surface beyond what traditional software composition analysis can handle.

It adds a second point about upstream code. According to the guide, frontier models are very effective at recognizing the signatures of known, already-patched vulnerabilities in upstream components that remain unpatched.